A valuation football field chart, as built in Task 4 of the initiating-coverage skill in Anthropic's financial-services repository, gives each valuation method its own horizontal bar. The bar runs from the method's low price per share to its high price per share, and a dollar label sits at each end. Two vertical lines cross the bars: a red dashed line for the current share price and a solid black line for the target price.